**Bringing existing logins along**

Reporters in a newsroom are already signed in to a dozen research sites in their everyday browsers. They complain to Hamid, the systems administrator, about logging in to each one again before Claude can use it.

In Claude Desktop on third-party (3P), version 20.12914.0 or later, Hamid can let users copy cookies from Chrome, Edge, Brave, or Firefox into the built-in browser, so that websites open already signed in:

```json
{
  "builtinBrowserEnabled": true,
  "builtinBrowserDataImportEnabled": true
}
```

The `builtinBrowserDataImportEnabled` key is off until he sets it, and it isn't available in organizations managed from the Enterprise Admin Console. After an import, Claude can use those websites as the signed-in reporter, under the newsroom's site policy and Anthropic's site safety check. A single sign-on sign-in can come along and open other company websites too. On Windows, only Firefox's cookies can be imported.